A price-research agent on `claude-sonnet-5-5` compares laptops across three retailer tabs. The developer's browser code keeps a single "current page" variable and runs every action on it. After that page is closed, none of the remaining tabs is marked as current.

Both shortcuts break rules of the browser toolset in Anthropic's Python and TypeScript SDKs (beta), where his driver subclasses `BetaAbstractBrowserToolset20260801`.

The first rule concerns the state report that `_browser_state` (`browserState` in TypeScript) returns. When any tab is open, exactly one must be active. After closing the active tab, his driver has to mark one of the remaining tabs as active, and it can never mark two.

The second rule concerns members, the actions Claude calls. Every member that takes a `tab_id` must act on the tab it names. He replaces the single variable with a lookup from tab ID to page.